**Is there a Claude Cowork skill for getting ready for one specific sales call?**

I've got a meeting booked with a prospect, and honestly I always walk in underprepared. I'd love something that tells me about the people attending and suggests how to run the conversation. Does that exist?

**Answer:** It does. The Sales plugin for Claude Cowork includes a skill named /call-prep, which prepares you for a sales call with three things: context on the account, research on the attendees, and a suggested agenda.

The same plugin also has /account-research, which researches a company or person for actionable sales intel. For a booked call where you want attendees and an agenda covered, /call-prep is the match. If your admin manages plugins, the Sales plugin may not be available to you yet.